**Q: First day with vaults in Go. Could someone give me the basic create, read, change and list calls?**

All four are beta methods on `client.Beta.Vaults` in the Anthropic Go SDK (anthropic-sdk-go).

- `New(ctx, anthropic.BetaVaultNewParams)` sends `POST /v1/vaults`.
- `Get(ctx, vaultID, anthropic.BetaVaultGetParams)` sends `GET /v1/vaults/{vault_id}`.
- `Update(ctx, vaultID, anthropic.BetaVaultUpdateParams)` sends `POST /v1/vaults/{vault_id}`.
- `List(ctx, anthropic.BetaVaultListParams)` sends `GET /v1/vaults`.

The first three return `*anthropic.BetaManagedAgentsVault`. `List` returns `*pagination.PageCursor[anthropic.BetaManagedAgentsVault]`, a cursor-paginated page of vaults. Every one of them returns an error as its second value.

```go
vault, err := client.Beta.Vaults.Get(ctx, vaultID, anthropic.BetaVaultGetParams{})
```

Only `Get` and `Update` need a vault ID, which you pass as a string right after the context.